A technical writer built a Claude Code plugin that enforces a style guide. He wants to see how consistently it works over more attempts, so he has been rerunning the whole suite by hand and tallying results in a spreadsheet.

`claude plugin eval` (Claude Code v2.1.269 or later) already repeats each case, and `--runs <n>` sets how many times. The number applies per case and per arm, an arm being one side of the comparison: with the plugin, or the no-plugin baseline. When the option is absent, a case's own `runs` value is used, and a case without one runs 3 times.

```bash
claude plugin eval . --runs 5
```

Each run is a real model call on his account, so a higher count uses more of his plan's usage or adds to his API bill.